The ICD-10-CM Coding Skill, part of the Claude for Healthcare plugin, was written for and validated on outpatient encounter coding: primary care, ambulatory follow-ups and minor injury visits. Two areas are not specifically covered. One is inpatient-specific conventions, namely POA indicators and DRG considerations. The other is specialty regimes with heavy 7th-character logic, namely poisonings/adverse effects and obstetrics.